A web page obtains its Zoom Cobrowse SDK JWT by posting who the user is and which role they play, then reading `token` from the JSON reply. Sending `role` as 1 requests a customer token and 2 requests an agent token, with `userId` and `userName` alongside.

```javascript
const response = await fetch("https://YOUR_TOKEN_SERVICE_BASE_URL", {
  method: "POST",
  headers: { "Content-Type": "application/json" },
  body: JSON.stringify({
    role: 1,
    userId: "customer_" + Date.now(),
    userName: "Customer"
  })
});
const { token } = await response.json();
```

The service answering this request is the token endpoint from the zoom-cobrowse-sdk skill's quick start.